**Pass, normal or fail: judging a tunnel test**

A `401` that appears before sign-in is no reason to troubleshoot a Claude Enterprise MCP tunnel, because it's expected. Success looks like a `200` or a `202` logged at the moment of the test tool call. Start tracing where the request failed if the call left no log line or produced a different code. These codes are your MCP server's responses, recorded in the `status` field of the `request completed` line in the `mcp-proxy` log.